Record the origin of each ID as you parse a Claude Enterprise chat, because origin decides which Claude Compliance API endpoint to call for content or metadata. Take `claude_file_01Qm7RzKdTgWnYbVx3HcLpE5`: it begins like an entry in `files`, the user-attachment array, but if Get chat messages listed it in `generated_files` next to `claude_gen_file_...` IDs, it goes to the endpoint for `generated_files`. The rule is to handle IDs as opaque strings. Deleting files that Claude gave a user is the single case in which the prefix counts.